**Declared in files versus added by script: configuration in the Daily brief quickstart**

Configuration for the Daily brief quickstart, a Claude Managed Agents project in anthropics/claude-quickstarts, arrives by two mechanisms. Most of it is declared in the six files under `agents/daily-brief/` (agent, environment, two memory stores, vault, deployment), which `ant apply` reconciles. The credentials come separately, from `agents/setup.sh`.

| Item | How it is supplied |
|---|---|
| Vault container | `ant apply` manages it |
| Two credentials in the vault | `agents/setup.sh` runs `ant beta:vaults:credentials create`; `ant apply` never touches vault contents |
| Link from deployment to vault | The script writes the ID into `vault_ids` |
| Link from deployment to memory stores | File path entries in `deployment.md` |

The last two rows differ in an important way. A deployment takes vault IDs and not a file reference, whereas memory stores are listed by path:

```yaml
- path: ./memory_store_x.yaml
```

Writing them as `memory_store_id: ./...` is a mistake, and its symptom is a plan of 3 resources instead of 5.

Other declared lines have recognizable symptoms when they break. Without `type: vault`, `ant apply` cannot identify what resource `vault.yaml` describes, although an `ant` version below 2.0 gives the same complaint. Dropping `allow_mcp_servers: true` from `environment.yaml` surfaces when a run starts, as `mcp_egress_blocked_error`. The budget amount has to be a quoted string in cents, so "500" means $5, and the message `400 invalid value for string field amount` is the sign to check that format.